# Deciding what to work on: a guide to the cwc-long-running-agents conventions

The example `CLAUDE.md` in Anthropic's GitHub repository anthropics/cwc-long-running-agents settles several questions about where a long-running Claude Code agent should put its attention. Each situation below has a prescribed response.

**The session has just opened.** Read `PROGRESS.md` before doing anything else. It is the previous session's handoff note, and it is also the list from which the session's work is drawn.

**`PROGRESS.md` is missing.** Create it immediately with the headings `## Done`, `## In progress`, `## Next` and `## Notes`, all four left empty.

**Several items are waiting.** Take exactly one for the session. Under the rule called "One feature at a time", that item must be finished before another begins, and finished means that tests pass and a screenshot has been verified.

**The user hands over a new task mid-session.** Add it to `PROGRESS.md`, then finish the current item first.

**A message arrives beginning with `OPERATOR STEERING:`.** Give it higher priority than the current plan. Messages with this prefix come from a human by way of the steer hook, a script that, according to the config's README, shows the agent the content of `./STEER.md` once and then clears it. The `CLAUDE.md` places this instruction under the heading "If you're told to stop".

The last two cases both involve input from a person during a session, and they are handled differently. An ordinary new task from the user is written down and waits until the item in hand is done. A message carrying the `OPERATOR STEERING:` prefix outranks the plan that Claude is following.